Server-side history comes with a retention consequence that belongs in a migration plan. When an agent's conversation is stored for you rather than resent by your code, the transcript remains in place until you delete it, because the session holding it is stateful. This is how sessions work in Claude Managed Agents (beta, header `managed-agents-2026-04-01`). The product is not eligible for zero data retention (ZDR), except when Managed Agents is self-hosted under Legacy ZDR.